Three skills in the private-equity plugin of Anthropic's Claude for Financial Services cover deal analysis and the committee write-up. unit-economics (`/unit-economics`) works on ARR (annual recurring revenue) cohorts, LTV/CAC, net retention and revenue quality. returns-analysis (`/returns`) builds IRR/MOIC sensitivity tables. ic-memo (`/ic-memo`) drafts investment committee memos. As with other output from the repository's agents, such memos are drafts staged for review by a qualified professional.